**Second request can't find the file the first one wrote. Same API key, same tool. Why?**

A Messages API request with the code execution tool and no `container` argument runs in a new container. In the Python SDK, take the ID from the first response's `container.id` and pass it as `container=`, keeping the tool in `tools`:

```python
client = anthropic.Anthropic()
tools = [{"type": "code_execution_20250825", "name": "code_execution"}]

first = client.messages.create(
    model="claude-opus-5-6",
    max_tokens=4096,
    messages=[{"role": "user", "content": "Save a random number to '/tmp/number.txt'"}],
    tools=tools,
)

second = client.messages.create(
    container=first.container.id,
    model="claude-opus-5-6",
    max_tokens=4096,
    messages=[{"role": "user", "content": "Read '/tmp/number.txt' and double the number"}],
    tools=tools,
)
```

The second call now works in the same container, where `/tmp/number.txt` exists. Containers expire 30 days after creation. A request that references an expired one returns an error, so resend it without `container` to get a new container.